The deployment script for a hotel-booking assistant asks Anthropic to check a new Google Cloud Storage bucket, receives a 400 error, and resends the same request in a loop. The developer hasn't looked inside the error.

That request is the Admin API's activate call for an External Storage, Anthropic's record of a bucket used for customer-owned storage in Enterprise Frontier Safeguards (in beta). When a setup check fails, the 400 error has `error.details.error_code` set to `storage_verification_failed`, and the instructions are in `error.details.failed_checks`.

1. Read each `message` in `error.details.failed_checks` and do what it says.
2. If the fix involved running the Terraform apply again, wait 10 minutes.
3. Send the activate request again.

One case changes the target of the request. If a `message` tells you to create new External Storage, activate the new record instead of the old one.